Hana markets a meal-kit startup and is building one ad out of three generated clips. She asks whether to put the on-screen words on each clip first or wait until they are joined.

For multi-segment UGC (user-generated content) pipelines, the quickdesign skill in the anthropics/claude-plugins-community repository tells Claude to wait. The order is to generate the video clean, with no subtitles from the Seedance video model, concatenate the segments into one file, and then caption that final video once:

```bash
quickdesign video subtitle ./final.mp4 -o ./final-subbed.mp4 --wait
```

The skill says not to subtitle each segment individually. Running the command on the final concatenated output keeps the timing continuous, so captions do not restart at the cuts between Hana's three segments.